**I assumed a map made through the MindMeister plugin in Claude could only be viewed inside MindMeister. Is there really no way to get a file out?**

There is a way. Once authorized, an AI assistant connected through the MindMeister MCP server can export maps in four formats: PDF, PNG, DOCX or TXT. It can also share a map as a link, and MindMeister describes these links as view-only, so they are for letting someone look at the map. If a colleague wants a Word document of a brainstorming map, DOCX covers that, while PNG gives an image and TXT gives plain text. The server's tool list includes `mm_maps_export` and `mm_share_links_create`.